The Identity Provider (IdP) offers a way to regain Admin or Owner access lost after enabling group mappings in Claude or Claude Console. The affected person assigns themselves, in the IdP, to a group that maps to an Admin or Owner role. Under just-in-time (JIT) provisioning, they then log out and log back in to regain access. Under SCIM, they ask another Admin or Owner to click "Sync" in the Organization and access settings, or they wait for the automatic sync cycle.